Dozens of tools spread over several Model Context Protocol (MCP) servers do not all have to be surfaced for every query. A Messages API request using the MCP connector (beta) can surface only the relevant ones by pairing the Tool search tool with deferred loading. Each server's toolset can choose separately. Here only the second server sets the option, named `defer_loading`:

```json
{
  "tools": [
    { "type": "mcp_toolset", "mcp_server_name": "mcp-server-1" },
    {
      "type": "mcp_toolset",
      "mcp_server_name": "mcp-server-2",
      "default_config": { "defer_loading": true }
    }
  ]
}
```